**Limiting who uses Claude in Slack on a Team plan**

An organization on the Team plan that wants fewer people using Claude in Slack has one option: an Owner turns on **Restrict to your organization**. Choosing users role by role is not possible on that plan, because Team plans offer no role-level control for Claude Tag. Allowing some roles and excluding others is called role restriction, and Claude Tag offers it only on the Enterprise plan.